During evening peaks, a freight dispatch tool cannot afford many "server overloaded" errors from the Claude API, since drivers are waiting on route summaries. The operations lead asks the developer what availability figure belongs in the internal planning document, given that the company has a contract for reserved capacity.

The contract is a Priority Tier commitment. Priority Tier aims for 99.5 percent uptime and gives requests prioritized computational resources. The API handles these requests ahead of all others, which helps keep overload errors down even at busy times. The developer should record 99.5 percent as a target. The standard tier, which is the default for API requests, offers best-effort availability.

Priority Tier is open only to organizations with an existing commitment, through their contract end date. New commitments are not sold.